**`claude_project_tag_key_updated`**

`claude_project_tag_key_updated` is the Compliance API activity type for a change to a tag key for Claude projects (a cost code is one example of such a key). Anthropic returns it from `GET /v1/compliance/activities`, with the key identified in `claude_project_tag_key_id`. Its `action` field says what changed and takes one of seven values:

- `archived`
- `unarchived`
- `prompt_on_new_projects_updated`
- `allow_on_chats_and_sessions_updated`
- `require_on_chats_and_sessions_updated`
- `allowed_values_changed`
- `unspecified`